When computers could no longer start Code sessions on an SSH host after a November 2026 Claude Desktop update, or failed to reach running ones, a missing Claude Code version on the host was one cause. This applied where an administrator installed Claude Code on the hosts by hand or served it from an own mirror. The required version became 2.1.330, and it was meant to be added ahead of the update. The release that set this requirement, and that also bundled Claude Code 2.1.330, was Claude Desktop v6.28899.6 of 2026-11-20.